A platform lead watched a new hire mistype an environment name as "prodution" in the team's deploy command. He wants the command to stop on a typo before it does anything else.

The argument validation pattern handles this. It is described in the advanced-workflows reference of the command-development skill, inside the plugin-dev plugin of Anthropic's claude-plugins-official repository. A Claude Code slash command with `argument-hint: [environment]` compares `$1`, its first positional argument, against a list of allowed values:

```markdown
valid_envs="dev staging production"
if ! echo "$valid_envs" | grep -w "$1" > /dev/null; then
  ERROR: Invalid environment '$1'
  Valid options: dev, staging, production
  Exit.
fi

Environment validated. Proceeding...
```

On a mismatch the command names the invalid value, lists the valid options and exits, so the new hire sees what went wrong and what to type instead. Only a matching value reaches the "Proceeding..." line.